The schema format in the Claude Cookbook guide "Text to SQL with Claude" (September 23, 2024) is plain text. Each table opens with a line `Table: <table name>`, followed by one ` - column (TYPE)` line per column, for example ` - salary (REAL)`. A blank line separates one table from the next. For the guide's SQLite test database, Claude receives this description inside the prompt:

```
Table: departments
 - id (INTEGER)
 - name (TEXT)
 - location (TEXT)

Table: employees
 - id (INTEGER)
 - name (TEXT)
 - age (INTEGER)
 - department_id (INTEGER)
 - salary (REAL)
 - hire_date (DATE)
```